**Timeline: Uber's security work with Claude, as described by its CISO**

Philip Martin is Uber's Chief Information Security Officer (CISO). His team protects Uber's data along with the riders, drivers and couriers who use a marketplace handling over 40 million trips and delivery orders a day. His account of the team's AI work falls into four stages.

**Before Claude Code existed.** Martin's team was already using Claude for threat modeling, the practice of working out how a service could be attacked. Team members assembled the context by hand.

**October 13, 2026.** Anthropic published an interview with Martin in its Perspectives category. It covered monitoring and observability for AI agents, and how Uber's open-source tooling works alongside Enterprise Frontier Safeguards, safeguards that Uber worked on with Anthropic's team. By that date, with Claude Fable, Claude gathered the threat modeling context itself from code, design docs and ticket history.

**Expected next.** Martin said he thought Enterprise Frontier Safeguards would feed, as a data source, into AI Detection and Response (ADR), Uber's open-sourced product for real-time telemetry and action on agents. He counted those two, plus Uber's LLM gateway, as the company's overall AI security architecture. The gateway builds a perimeter and controls how AI is used within Uber.

**The "not-too-distant future."** Martin said he could imagine every service having an associated agent that understands it very well. Those agents would talk to one another about the threat model, in the same way the services might talk in production. His prediction was that this team-of-agents effect would take the work "to the next level of efficacy."

The first two stages report what had happened. The last two are Martin's expectations as of the interview date.